**Q: Can a Claude Code mod read whatever text I've highlighted on screen?**

Yes, in fullscreen mode. Claude Code 2.1.288, released October 2, 2026, added this call for mods, which are plugins that modify Claude Code's deeper behavior:

```
$.ui.selection()
```

It returns the text you last selected in fullscreen mode. When the selection lies within one transcript row, it returns that row as well. Two conditions matter when you build on it: the selection it reports is the one made in fullscreen mode, and the row is returned only for a selection contained in a single transcript row, so a mod shouldn't count on getting a row for a selection that spans several.